**`ending_at`**

`ending_at` sets the exclusive end of the range on `GET /v1/organizations/analytics/usage`, the beta token usage endpoint of the Claude API. It is required when `time_bucket_width` is set. Without `time_bucket_width`, it defaults to the earlier of now and `starting_at` + 31 days. A range may span at most 31 days. With `claude_project_id` or a tag in `group_by[]`, the limit can be lower and `ending_at` can be required.

```
GET /v1/organizations/analytics/usage?starting_at=2026-03-01T00:00:00Z&ending_at=2026-04-01T00:00:00Z
```